Several different problems produce a 400 when a Claude Enterprise organization calls the beta Admin API endpoint `POST /v1/organizations/users/{user_id}/sign_out`, so the status alone doesn't identify the cause. An attempt on the primary owner, for example, returns this body in the standard Claude API error shape:

```json
{"type": "error", "error": {"type": "invalid_request_error", "message": "...", "details": {"error_code": "cannot_sign_out_primary_owner"}}, "request_id": "req_..."}
```

Here `error.type` is `invalid_request_error`, while the value that names the exact failure is nested one level deeper, in `error.details.error_code`.